**`computer_toolset_20260801`: member list and call shape**

One `{"type": "computer_toolset_20260801"}` entry in a Claude API request's `tools` array supplies 17 member tools: `screenshot`, `zoom`, `left_click`, `right_click`, `middle_click`, `double_click`, `triple_click`, `left_click_drag`, `mouse_move`, `left_mouse_down`, `left_mouse_up`, `cursor_position`, `scroll`, `type`, `key`, `hold_key` and `wait`. Every call is a `tool_use` block naming one member and carrying `"toolset_name": "computer"`. Its `input` contains that member's parameters and no `action` field. Claude Opus 4.7, Claude Opus 4.6, Claude Sonnet 4.6 and Claude Opus 4.5 use only the earlier `computer_20251124` version, which needs a beta header.

```json
{
  "type": "tool_use",
  "id": "toolu_...",
  "name": "key",
  "toolset_name": "computer",
  "input": { "text": "Tab", "repeat": 4 }
}
```